**What actually comes in the ClickHouse plugin on the Claude marketplace? Is it just a database connector?**

It is more than a connector. The ClickHouse plugin listed in the Claude plugin marketplace is a Claude Code plugin, and it bundles three kinds of component: skills, rules and MCP. The skills cover ClickHouse best practices. The marketplace listing sums up the package in one line: "ClickHouse Claude Code plugin: skills (ClickHouse best practices), rules and MCP." Alongside those components, the listing describes the plugin as a way to connect Claude to ClickHouse Cloud databases and work with them through natural conversation.